Showing that modernized code still does what the legacy system did depends on having something to check it against. Comprehensive unit tests or evaluation suites give an organization the means to validate this functional equivalence between old and new. For that reason, the first step recommended to organizations beginning code modernization is to assess what testing and validation capabilities they have. The recommendation appears in Chapter 07 of The Code Modernization Playbook, Anthropic's guide to the subject.